**How do I control where my mod sits in the run order during a Claude Code test?**

Use `tier`, a function in the Claude Code test kit, the `claude-code/testing` module. A tier is a mod's place in the order mods run in. Import `tier` together with the other helpers and call it one time, at the top of the TypeScript test file:

```typescript
import { expect, test, tier } from 'claude-code/testing'

tier('prepend')
```

You can load the mod under test as `prepend`, `append`, or `builtin`. The `prepend` call shown here loads it ahead of every other mod, which suits a policy mod that has to refuse other mods before they load. The call belongs at file level, outside your `test()` bodies.